Lucía, who maintains a connector for a gym-membership platform, is getting ready for Verified review in the Claude connectors directory. Her quickest idea is to borrow a friendly customer's login and paste the password into the developer portal so that it is there when someone needs it.

Both halves of that plan are wrong. Verified review includes a hands-on test, and for a connector that needs sign-in, the account offered should be a test or sandbox account, not one that belongs to a real customer. Credentials also don't go in the developer portal. A reviewer emails the developer to request test access.

Lucía creates a sandbox account, loads it with sample members and classes, and holds on to the login until the reviewer's email arrives. A Community listing would have needed no test account.